**A customer left our product, and I'm done with the vault I made for their MCP logins in Claude Managed Agents. How do I retire it from Ruby code?**

Archive it. The Managed Agents Ruby SDK has an `archive` method under `client.beta.vaults`, in the beta namespace, and you hand it the vault's ID positionally:

```ruby
client.beta.vaults.archive(vault.id)
```

A vault is the container for MCP server credentials, such as a Slack OAuth token, that sessions attach through `vault_ids`. The ID to pass is the one `client.beta.vaults.create` returned, a string beginning with `vlt_` like `"vlt_01ABC..."`. Be sure to supply the vault's ID here rather than the ID of a credential stored inside it.